Students paste chemistry notes into a flashcard maker and get a deck back. The developer, now moving to Claude Haiku 5.5, wrote the save step on the assumption that every response holds cards. What happens when the request is turned down?

Claude Haiku 5.5 has safety classifiers that can decline a request, which is new compared with Claude Haiku 4.5. A declined request is marked in the field that reports why the response ended:

```
stop_reason: "refusal"
```

Server-side fallback isn't available for Claude Haiku 5.5, so handling falls to the app's own client code. The flashcard maker should check `stop_reason` before parsing anything. On `"refusal"`, it skips the save and tells the student that no deck could be made from those notes. The developer should also remove any prompt instructions that ask the model to write its reasoning.